Patrons of a public library ask a small assistant about opening hours and renewals. It runs on Claude Haiku 4.5 in Claude Managed Agents, each prompt is roughly 2,000 tokens, and the developer cannot see why the repeated instructions never get cheaper. Managed Agents applies prompt caching itself, billing context it has already seen as cache reads, but every model has a minimum cacheable prompt length. For Claude Haiku 4.5 it is 4,096 tokens, so these prompts fall short. For Claude Haiku 5.5 it is 512 tokens.

Anthropic saw the same pattern in its October 2026 test of 79 scripted Managed Agents tasks: Claude Haiku 4.5 did not cache 80% of its requests, each of which had a prompt of about 4,100 tokens or fewer. The library's prompts clear Claude Haiku 5.5's minimum, so the developer should test that upgrade on the assistant's own tasks before switching.